The entry script for a translation agency's per-job container has grown twenty lines of argument parsing to pass job, environment and session identifiers along. The containers are started through `ant beta:worker poll --on-work`, which serves a self-hosted Claude Managed Agents environment.

That parsing can go. In the Python SDK, `EnvironmentWorker.handle_item()` services one already-claimed work item and fills in whatever isn't passed:

- IDs fall back to `ANTHROPIC_WORK_ID`, `ANTHROPIC_ENVIRONMENT_ID` and `ANTHROPIC_SESSION_ID`.
- The key falls back first to the worker's own `environment_key`, then to `ANTHROPIC_ENVIRONMENT_KEY`.
- The per-session secret falls back to `ANTHROPIC_WORK_SECRET`.

Inside an `ant beta:worker poll --on-work` container, `handle_item()` therefore needs no arguments. The order for the key matters: a worker constructed with `environment_key` uses that value ahead of the variable.